Mei-Ling, a product designer, is sketching a chat in which an agent analyzes spreadsheets. She wants users to see what the agent is doing in a readable form, and to approve each shell command before it runs, even if they refresh the tab halfway through.

The `assistant-ui/` quickstart for Claude Managed Agents, in Anthropic's claude-quickstarts repository, shows both patterns. Tools render as their own cards:

- a terminal for `bash`
- source cards for `web_search`
- a diff for `edit`
- a chart for `show_chart`, which is executed on the client

Approval comes from setting bash to `always_ask`. Each command then parks the session, the server-side session in which the agent works, and the chat renders an inline Allow/Deny gate. That gate survives a reload, so a user who refreshes the page still finds the pending decision waiting.